The week before a long holiday, the head of a three-person security team at an architecture firm hesitates to approve everyone's leave. Several AI agents will keep running, and he is unsure how to judge whether the monitoring is good enough.

Anthropic's Zero Trust for AI Agents guide offers two questions that security teams should be able to answer. The first: "would we know within an hour if an agent went rogue?" The second: "Can the team take time off without worrying about undetected agent misbehavior?"

If the answers are uncertain, the guide says, the foundational controls need more work. His hesitation is already an uncertain answer to the second question. He can put both questions to the team and treat any doubt as a sign to return to those controls.